# Change checklist: moving a live Helm MCP tunnel stack fully behind a forward proxy

Use this checklist in Claude Enterprise when a running MCP tunnel stack on Helm already has your network's HTTP forward proxy listed under `networkPolicy.egress.mcpServers`. The tunnel client, which is the component that connects to Anthropic, still has a direct route at this stage. This second change removes it.

**Gate**

- [ ] The tunnel client's `doctor` command has passed on every gateway pod. For both `relay.anthropic.com` hostnames, a `path` line names the forward proxy and an `auth` line starts with `OK`. If any pod fails, stop, because a client without the proxy's address loses its connection when the direct route closes.

**Edit and apply**

- [ ] In `values.yaml`, set `networkPolicy.egress.anthropic` to the forward proxy's IP ranges and port.
- [ ] Take the forward proxy, and nothing else, out of `networkPolicy.egress.mcpServers`.
- [ ] Apply the change to the running tunnel stack.

**Confirm**

- [ ] Run these commands. If the install has a different install name, put it where `mcp-tunnel` appears.

```bash
kubectl -n mcp-tunnel get pods -l app.kubernetes.io/component=gateway
kubectl -n mcp-tunnel logs -l app.kubernetes.io/component=gateway -c tunnel-client --prefix --tail=-1 |
  grep -E "relay authenticated|at capacity"
```

- [ ] The `READY` column reads `2/2` for each pod.
- [ ] Your route names appear in the `relay authenticated` lines.
- [ ] The filter returns no `at capacity` line.
- [ ] A tool call through the tunnel has been made as the last test.